A Kubernetes cluster may have tainted nodes on which the pods of the Claude Enterprise MCP tunnel stack should run. On a Helm install, that case involves two chart values in `values.yaml`. Letting the pods onto the tainted nodes is handled by `tolerations`. If the pods should also stay on those nodes, add `nodeSelector` alongside it.